A developer at a legal research platform keeps a spreadsheet of the storage buckets that each law firm customer has registered. The sheet drifts out of date whenever someone forgets to edit it, and she wants her internal dashboard to read the real list from Claude Platform.

Her customers use Enterprise Frontier Safeguards (EFS) with a customer-held bucket, meaning that the customer, rather than her company, holds the storage. The Admin API can list a customer's registered buckets directly:

```
GET /v1/organizations/external_storage
```

The request needs a credential that authenticates to the Admin API. The API's vocabulary differs from hers: it calls these buckets External Storage, which is why the path ends in `external_storage` rather than a word like "buckets". To narrow the result to particular firms, she adds the `user_profile_ids[]` filter with those customers' user profile IDs.